The Developer API key or the workspace ID sent with a Claude Platform request determines which workspace that request uses. This matters for Enterprise Frontier Safeguards (EFS), the beta Zero Data Retention offering for eligible organizations that use Claude's most capable models. EFS applies to a whole workspace, so a request is under EFS when its key or workspace ID points to a workspace where EFS has taken effect.